Field technicians at a solar-installation company photograph the error screen on an inverter, and today an office clerk retypes what the picture shows before the question goes to Claude Opus 4.5. That retyping step can go. Claude Opus 4.5 takes two kinds of input, text and images, so the app can pass along the photo as well as the technician's typed description of the fault.

What comes back is text. The model can write out troubleshooting steps or a work-order note, but a request for an annotated copy of the photo or a drawn wiring picture falls outside its output type, and the app would need another way to produce one.

Before investing further in this integration, the developer should note that Claude Opus 4.5 is deprecated, retires on January 22, 2027, and has Claude Opus 5.6 as its recommended replacement.